**Decision guide: when is `roles/claude.user` enough, and when is `roles/claude.admin` required?**

Claude Models on Google Cloud (Anthropic managed) offers three predefined Google Cloud IAM roles: Viewer, User, and Admin. User covers workspace resources, and Admin adds the permissions checked on the Anthropic organization.

**Choose `roles/claude.user` for managing memory stores.** It includes all six `memoryStores` permissions: `create`, `get`, `list`, `update`, `archive`, and `delete`. Creating a store with `POST /v1/memory_stores`, archiving it with `POST /v1/memory_stores/{memory_store_id}/archive`, and removing it with `DELETE /v1/memory_stores/{memory_store_id}` need nothing higher. Viewer is limited to `get` and `list`.

**Choose `roles/claude.user` for operating deployments.** The eight permissions are `deployments.create`, `get`, `list`, `update`, `archive`, `run`, `pause`, and `unpause`, and User holds every one. Each of the last four maps to the route of the same name, as `deployments.run` does to `POST /v1/deployments/{deployment_id}/run`. Here too Viewer can only get and list.

**Choose `roles/claude.user` for working with dreams.** It provides `dreams.create` for `POST /v1/dreams`, plus `dreams.archive` and `dreams.cancel` for `POST /v1/dreams/{dream_id}/archive` and `POST /v1/dreams/{dream_id}/cancel`. The two read permissions, `dreams.get` and `dreams.list`, are in all three roles. Because Dreams is in research preview, you also need to request access.

**Choose `roles/claude.admin` for encryption key registrations.** The permissions `externalKeys.create`, `get`, `list`, `update`, and `delete` guard the routes under `/v1/organizations/external_keys`. Neither User nor Viewer can so much as list the registrations.

**Choose `roles/claude.admin` for usage and cost reports.** `usageAnalytics.list` opens `GET /v1/organizations/usage_report/messages` and `GET /v1/organizations/analytics/usage`. `costAnalytics.list` opens `GET /v1/organizations/analytics/cost`. The other two predefined roles include neither.